JWT validation is the security boundary of a bootstrap handler, the HTTPS endpoint that returns per-user config to the Claude for Office add-in. The JWT is the user's Entra token, which the add-in sends when the manifest sets `entra_sso=1`. The handler verifies the signature against Microsoft's JWKS (its published key set), checks the `aud` and `iss` claims exactly, and pulls `oid` for the user lookup. The `/claude-for-msft-365-install:bootstrap` command calls a handler that skips this and trusts `preferred_username` from an unverified token "an open endpoint with extra steps."